The scientific-problem-selection skill in Anthropic's bio-research plugin is a conversational framework for systematically choosing scientific problems, and it cites one paper as its foundational reference. That paper is "Problem choice and decision trees in science and engineering" by M.A. Fischbach and C.T. Walsh. It was published in 2024 in the journal Cell, volume 187, on pages 1828-1833.